ADC (Application Default Credentials) is the third and final entry in the list that the SDK client for Claude Models on Google Cloud (Anthropic managed) walks through to find credentials:

1. A token provider, meaning a function or token source that returns an access token, passed at client creation.
2. A Google credentials object passed at client creation, an option that the Go SDK doesn't have.
3. ADC.

The first one found is the one used.